**Q: I'm counsel at a public university. The employment-legal plugin's investigation intake asked whether we're a public employer. Why does it care?**

The question screens for Garrity issues. The internal-investigation skill in Anthropic's claude-for-legal repository asks whether the company is a public employer (a government entity, public university, or state or municipal agency) or is otherwise acting under color of state law. If the answer is yes, as it is for a public university, the matter is flagged for Garrity research. The skill explains that compelled statements in public-sector investigations have special use-immunity consequences, and that they change how interviews must be conducted and documented. It directs that no interviews take place until the protocol is adjusted.